A consultant has an afternoon to show a payer client a first screening of test claims and needs the steps in order. The fraud-detection skill in Anthropic's experimental Claude for Healthcare plugin starts like this:

```bash
cd skills/fraud-detection
export CLAUDE_HEALTHCARE_DATA="${CLAUDE_HEALTHCARE_DATA:-$HOME/.claude/data/healthcare}"
node scripts/fetch-reference.js 2026q3
claude
```

The `fetch-reference.js` step runs one time and downloads about 2GB of reference data into `$CLAUDE_HEALTHCARE_DATA/fraud-detection/data-cache/`. Before launching `claude`, the consultant follows the skill's LOAD-CLAIMS.md file to populate `corpus.duckdb`, in that same `data-cache/` directory, from the claims extract. Once Claude is open, she runs `/fraud-detection`.

The skill's second stage judges gray-area findings one by one, and she can let the client watch that per-finding fan-out live with `/workflows`.